Tenants text a property manager about leaks and broken heaters, and a backend turns each message into a work order. To guarantee parseable fields, the developer has always required the model to call one particular function. On Claude Fable 5.2 that request is rejected.

Claude Fable 5.2 doesn't support forced tool use. In the Messages API, `tool_choice` set to `{"type": "tool", "name": "..."}` returns a 400 `invalid_request_error`, and loosening it to `{"type": "any"}` returns the same error.

The real goal is schema-valid JSON, and structured outputs provide it in two ways. One is strict tool use: set `strict: true` and keep this setting:

```json
"tool_choice": {"type": "auto"}
```

The other is JSON outputs. Neither is available for Claude Fable 5.2 in an organization with customer-managed encryption keys. Such an organization leaves out `strict` and validates the tool input in its own code.